**Long sentences, few paragraph breaks: where to put the fix**

*Release-notes drafts from Claude Fable 5.1 arrive as thick blocks of text, which I didn't see on Claude Fable 5. Can prompting help, and should it go in the system prompt?*

What you see matches a known difference. Claude Fable 5.1 rarely uses stock phrases and leaves little jargon unexplained, but in some cases it writes more densely than Claude Fable 5, with longer sentences and fewer paragraph breaks. It helps to add an instruction that names and defines the anti-pattern, called "mannered prose": writing that swaps direct statement for metaphor and flourish. On placement, a user message is the preferred spot. The system prompt is also an option for the same instruction.